Only one of the two code paths in a tabletop role-playing companion app is failing. Session recaps, written overnight by Claude Opus 4.8, come back normally. In-game narration uses the same model but asks for the quicker response option, and it errors every time.

The model is not gone. On November 30, 2026, Anthropic removed fast mode for Claude Opus 4.8, and requests to `claude-opus-4-8` that include `speed: "fast"` began returning an error. Claude Opus 4.8 itself remained available, which is why the recaps, sent without `speed`, still succeed.

The developer has two ways to repair the narration. Removing `speed` from those requests keeps them on Claude Opus 4.8, without fast mode. Migrating them to Claude Opus 5.5 allows `speed: "fast"` to stay in place. The recap path needs no change for this removal.